A team lead is reviewing a pull request for a Windows Zoom client and wants a checklist to confirm that the sign-in event handler is complete. The `AuthServiceEventListener` template in the Windows Meeting SDK guide of the partner-built Zoom plugin (anthropics/knowledge-work-plugins) serves as one. It declares all 6 required methods of the `IAuthServiceEvent` interface, each marked `override`:

```cpp
void onAuthenticationReturn(AuthResult ret) override;
void onLoginReturnWithReason(LOGINSTATUS ret, IAccountInfo* info, LoginFailReason reason) override;
void onLogout() override;
void onZoomIdentityExpired() override;
void onZoomAuthIdentityExpired() override;
#if defined(WIN32)
void onNotificationServiceStatus(SDKNotificationServiceStatus status, SDKNotificationServiceError error) override;
#endif
```

The sixth method, `onNotificationServiceStatus`, is Windows-only and must be implemented on Windows. The template wraps it in `#if defined(WIN32)` and `#endif` in both the .h file and the .cpp file. The reviewer therefore counts six declarations, looks for `override` on each, and checks for the wrapper in both files. A single missing method produces an abstract class error at compile time.